**All Standard seats on the scientist plan. What's the monthly invoice?**

It's $0. On the Claude Team plan for scientists, the discounted Team subscription for verified academic and nonprofit research groups, a Standard seat costs $0 per user per month. A workspace whose seats are all Standard therefore gets monthly invoices of $0. Charges begin if you add Premium seats, which cost $15 per user per month and provide five times more usage. Keep the time limit in mind: the discounted pricing lasts 12 months from sign-up, after which seats renew at the then-current price for this plan. Workspace admins are notified before that happens.